A `.skill` file is one way to distribute a single skill in Claude for Government, and a zip of the skill's folder is the other. Go to **Settings > Config**, open the **Plugins** card, click **Add plugins** and drop either file. In the preview, choose an install behavior and click **Add plugin**. The skill is added as a plugin, using the `name` from its `SKILL.md`. To modify a `.skill` file, unzip it, edit the files, and zip the folder that holds `SKILL.md`.